**Q: What would a nightly bot for Claude Enterprise "please raise my limit" requests look like? I don't want it rubber-stamping everything.**

Build it as a scheduled job on the Spend Limits API, with three stages.

1. Fetch pending requests from `GET /v1/organizations/spend_limit_increase_requests`, filtered to the `pending` status.
2. Run each request through your organization's approval policy. One example auto-approves when the member's current `amount` (their effective cap) is below a threshold and routes larger caps to a person for manual review.
3. Resolve each request with `POST /v1/organizations/spend_limit_increase_requests/{id}/approve` or `POST /v1/organizations/spend_limit_increase_requests/{id}/deny`.

The policy lives in your code, so you decide how cautious the bot is. It needs an Enterprise Admin API key with `read:spend_limits` for listing and `write:spend_limits` for approving and denying.